**New to this: how do I get the kind of token that the Claude API's federation rule endpoints want?**

There are two ways to get the OAuth access token with the `org:admin` scope that the Claude API's beta federation rule endpoints require. The first is to run this command:

```
ant auth login --scope org:admin
```

The second is to obtain the token through a workload identity federation rule. Workload identity federation is abbreviated WIF. Either route produces a credential accepted by the endpoints under `/v1/organizations/federation_rules`. An Admin API key is not a substitute, because those endpoints do not accept Admin API keys.